To keep storage costs on a separate bill, a finance lead at a ski-resort concierge app proposes opening a second AWS account just for buckets. The app serves Claude to resorts through Amazon Bedrock and has agreed to hold each resort's stored conversations itself.

The proposal has a cost of its own under Enterprise Frontier Safeguards (EFS), which keeps retained prompts and responses in customer-controlled storage. When the platform holds the S3 bucket for an end customer, the bucket should live in the AWS account that makes the requests. In any other account, the transcripts can leave out the platform's system prompt and tool definitions.

This matters to the app because whoever holds the bucket and KMS key also reviews Safety Cases. The team creates each resort's bucket in the account that sends its Bedrock traffic, in the Region where that resort's project will be.